`planning-goals`, the multi-item planning skill of the shopping agent in Anthropic's anthropics/commerce-agents repository, tells Claude to frame and fill a plan in the same turn once the request names the goal. That means running the searches, proposing one step per day, person or slot with items attached, and letting the catalog's gaps and substitutions do a question's work. A choice inside a step, such as how many of one item or whether the step is wanted at all, is written on that step as an assumption and is no reason to hold items back.